**Q: Minimum config for `anthropic_beta_tunnel_certificates`?**

One argument is enough. In the Anthropic Terraform provider, the `anthropic_beta_tunnel_certificates` data source requires only `tunnel_id`, a string holding the ID of the tunnel whose certificates you want to list. Tunnel IDs have the form `tnl_...`.

```hcl
data "anthropic_beta_tunnel_certificates" "minimal" {
  tunnel_id = "tnl_..."
}
```

Replace the placeholder with your tunnel's actual ID. The other arguments, `betas`, `include_archived` and `max_items`, are all optional and can be left out. An ID that starts with `tcrt_` identifies a certificate rather than a tunnel, so it is not the value that belongs in `tunnel_id`.